`stop_reason: "refusal"` is how Claude Fable 5.2 reports a declined request. The model runs safety classifiers, and when a request is declined the API answers with HTTP 200, not an error status. The response also carries a `stop_details` object, which names the policy area that fired. The value to look for in the response is:

```
stop_reason: "refusal"
```